A QA engineer wants Claude to run her browser checks against a web app in a remote session. Her helper script begins by downloading a browser and guessing where the executable ended up.

That step can go. Claude Code cloud sessions, which run on a remote VM, include Chrome for Testing at `/usr/bin/google-chrome`. The `CHROME_PATH` environment variable is already set to that same path, so her script can read the variable and stop hard-coding a location. To see the value, she asks Claude to run:

```bash
echo $CHROME_PATH
```

The session's Node.js tooling also includes chromedriver. Cloud sessions are available on Pro, Max, Ultra, and Team plans, and to Enterprise users with a seat that includes Claude Code.